**I'm scripting a pre-deployment check for our 3P fleet of Macs. How can I tell which Claude Desktop version the .pkg link is serving right now?**

The link is a redirect, and the redirect target carries the version. Send a `GET` request to the URL below, configure your HTTP client not to follow the redirect, and read the version number in the response's `Location` header.

```
https://claude.ai/api/desktop/darwin/universal/pkg/latest/redirect
```

The number you read is the newest Claude Desktop version whose rollout has completed. Before deploying the `.pkg` over an earlier install in a third-party (3P) deployment, your script should confirm that this version is 7.37095.0 or later and no older than the app on the Mac.